A craft brewery schedules its fermentation tanks with a script that has two problems: one branch crashes on a missing colon, and another runs fine but double-books tanks. The code is also hard to read. The brewery's part-time developer wanted Claude to repair it in place.

Both code debugging and code refactoring are uses for Claude Platform's text editor tool, which lets Claude view and modify files. For debugging, Claude can identify and fix bugs across the range from syntax errors, like the colon, to logic issues, like the double booking. For refactoring, it makes targeted edits that improve structure, readability and performance.

The developer includes `{"type": "text_editor_20250728", "name": "str_replace_based_edit_tool"}` in `tools` on a Messages API request to a supported model such as `claude-opus-5-6`, then describes the symptoms. The developer's application executes the `view` and edit commands that come back, since the tool is client-side.